An engineer embedding a sandbox in her Linux application ships the file-search program inside a single combined executable, and it isn't installed under its usual short command name. She needs to tell the sandbox how to call it.

Anthropic Sandbox Runtime (srt) uses ripgrep for its deny-path scan, and the Linux-only `ripgrep` option sets how ripgrep is invoked. The default is:

```json
{ "command": "rg" }
```

She can change `command` to point at her executable. Anything in `args` is passed before srt's own arguments, and `argv0` overrides `argv[0]` for a multicall binary, a program that decides what to do from the name it is called by. For her combined executable, that could look like this:

```json
"ripgrep": { "command": "/opt/app/multitool", "argv0": "rg" }
```